February 16, 2027, at 18:00 UTC (10 AM Pacific Time) is a deadline for administrators who run Claude Desktop on an LLM gateway and let people use Auto mode. At that moment one of the two possible reviewers of Auto mode actions stops, for every organization, and it stops in scheduled tasks, tasks, and Code sessions alike. The reviewer that goes away is Claude Code's built-in safety check, which is temporary.